**Q: I remember reading that teams using cubic, the Claude-based review tool, ship about 28% faster after a couple of weeks. Is that right?**

Yes. Anthropic's customer case study on cubic, the AI-powered code review platform that uses Claude, reported that teams shipped code 28% faster after two weeks of using it. The case study added that teams reached that speed while maintaining high quality standards, with first reviews completing in minutes instead of hours. The 28% describes shipping speed and is distinct from the study's 60x figure, which describes the feedback cycle: a first review in 2 minutes instead of 2 hours.